**Q: I'm new to regulatory writing. What kind of trial is FDA-Clinical-Protocol-Template.md in the anthropics/healthcare clinical-trial-protocol skill meant for? Ours isn't NIH-funded, so can we even use it?**

Probably, depending on your trial. The template describes itself as a suggested format for Phase 2 and 3 clinical trials that are funded by the National Institutes of Health (NIH) and conducted under a Food and Drug Administration (FDA) Investigational New Drug (IND) or Investigational Device Exemption (IDE) application. Investigators running such NIH-funded trials are encouraged to use it when they develop their protocols.

Funding from NIH is not a condition of use, though. The preface says the template may also be useful to others who are developing phase 2 and 3 IND/IDE trials, so a Phase 2 or 3 study under an IND or IDE fits that wider audience.